The SDK tool runner, which executes a developer's tools when Claude calls them, is supported with two APIs on the Claude API and on Claude Platform on AWS. One is the Messages API and the other is Managed Agents. Support for both is in beta, and both cover all models. These two platforms are the ones where Managed Agents appears among the APIs that the tool runner supports.